Marta, who maintains a Rails storefront, toggles an add-on in Claude Code, closes the menu, and sees a warning in place of the change she expected. Changes made in the `/plugin` menu go through `/reload-plugins`, which Claude Code runs for her when the menu closes. If that reload would trigger a full re-read, meaning the conversation could no longer be served from the prompt cache and would be reprocessed, Claude Code shows a warning and does not apply the reload. When Marta decides the slower, more expensive turn is acceptable, she applies it anyway:

```
/reload-plugins --force
```

Any prompt cache cost arrives on the first turn after the change applies. When no full re-read is involved, there is no such warning and closing the menu is enough.